**`POST https://api.anthropic.com/v1/environments` with curl**

`https://api.anthropic.com/v1/environments` is the Claude API URL for the beta Create Environment endpoint. The reference curl call posts JSON to it with four headers: `Content-Type: application/json`, `anthropic-version: 2026-10-21`, `anthropic-beta: managed-agents-2026-04-01`, and an `Authorization` header carrying the API key as a bearer token. Passing `-d` makes curl send a POST.

```bash
curl https://api.anthropic.com/v1/environments \
    -H 'Content-Type: application/json' \
    -H 'anthropic-version: 2026-10-21' \
    -H 'anthropic-beta: managed-agents-2026-04-01' \
    -H "Authorization: Bearer $ANTHROPIC_API_KEY" \
    -d '{
          "name": "python-data-analysis",
          "description": "Python environment with data-analysis packages."
        }'
```